A vaguely written product requirements document could let the AI portion of a legal review slip by. To prevent that, any detected AI component in a launch gets an explicit flag, and `/ai-governance-legal:use-case-triage [feature]` is run in parallel with the category-by-category framework walk. Claude receives this instruction from launch-review, a skill in the product-legal plugin of the claude-for-legal repository that Anthropic hosts on GitHub.